Someone who writes in Word and wants Claude to work alongside them in the document itself is looking for Claude for Word. What defines the product is where the work takes place: Claude and the user work together directly in the user's document. When the need is Claude's help inside a Word document, Claude for Word is the product that fits.